**What can't be reversed when you bring your own key to Claude**

If the key protecting your Claude data is deleted, Anthropic has no way to get that data back. Swapping in a different key or detaching the current one isn't possible either. The commitment begins when a key is attached to a Claude Platform workspace, or when it is added to a Claude Enterprise organization. These rules apply to customer-managed encryption keys (CMEK), including keys held in Azure Key Vault.